String formats in Claude structured outputs, which cover JSON outputs and tools with `strict: true`, come from a list of ten supported values: `date-time`, `time`, `date`, `duration`, `email`, `hostname`, `uri`, `ipv4`, `ipv6`, and `uuid`. A schema applies one of them to a string field, as shown below. Some schema rules and limits differ on Claude 5.5 and earlier models.

```json
{ "type": "string", "format": "date" }
```